**We grade every assistant turn separately in our Claude chatbot eval, since more granular seemed more rigorous. Most turns score well, yet some conversations clearly fail. What's going on?**

That's the known pitfall of per-turn grading. A turn can look fine on its own while sitting downstream of an earlier wrong turn. Suppose the assistant picks the wrong order early in a support chat, then gives tidy, well-formed answers about that order. Judged independently, the later turns score as good, although the conversation isn't. For multi-turn inputs, default to grading the conversation outcome. Besides per-turn scoring, you can grade the final response only or the trajectory as a whole. Keep per-turn grading only if you explicitly want it.